Finding security vulnerabilities, architectural risks and compliance gaps in a codebase is the stated job of one of the plugins in the Claude plugin marketplace on claude.com. The marketplace entry presents the tool as an AI-powered agent for DevSecOps (development, security and operations) that examines a project's code for all three problem types. That plugin is named Opsera DevSecOps.